**Two kinds of exclusion in the srt Windows profile grant**

Anthropic Sandbox Runtime (`srt`) enforces filesystem and network restrictions on processes at the OS level. Its Windows support, which is in alpha, includes a profile read grant that lets sandboxed commands read selected directories of the user's profile. Exclusions from that grant come in two kinds. Protected paths hold credentials, keys or tokens, so they are never granted and are explicitly denied to the sandbox group. The second kind is a location that is left ungranted but not closed, namely `%LOCALAPPDATA%\Temp`.

The deny on a protected path is written before anything is granted. Where one of the commonest protected directories does not exist yet, it is created empty so that it can carry the deny. A session cannot grant read access to a protected path, to anything inside one, or to a directory above one.

Among the protected paths are the profile's keys and sign-ins: `.ssh`, `.gnupg`, `.aws`, `.azure`, `.kube`, `.docker`, `.terraform.d`, `.wrangler`, `.vercel`, `.netlify`, `.claude`, `.config\gcloud`, `.config\gh` and `.config\configstore`. The same tools' Windows locations are covered too, for example `gcloud`, `GitHub CLI`, `gnupg` and `terraform.d` under `%APPDATA%`, and `%LOCALAPPDATA%\heroku`.

Also protected are `%LOCALAPPDATA%\Packages`, which holds packaged applications' data, and the library's own state directory, `%LOCALAPPDATA%\sandbox-runtime`. The library's CA key is kept elsewhere, outside the profile, in `%ProgramData%\sandbox-runtime`. Every other file that sits directly in the profile directory is excluded, apart from `.npmrc` and `.gitconfig`. A directory that the list does not name is not denied; it is simply not granted.